`getFullTranscriptionHistory()` is a live transcription method in the Zoom Video SDK for Web, and it comes with a caution. Under the key point "Handle large histories", the live transcription guide in the Zoom plugin, part of Anthropic's knowledge-work-plugins repository, warns that the method may return a Promise. The wording is "may", so the guide describes a Promise as a possible return and does not say that every call produces one.